Claude for Microsoft 365, the Office add-in in early access in Claude for Government, takes its identity from the host name in the address used to download its manifest, the XML file that tells Office where to load the add-in from. If the agency's Claude for Government host answers to more than one name, the administrator should pick one name and always download from it. Files downloaded under two names install as two separate add-ins.